**Update Project Tags (Claude API, beta organization endpoints)**

Update Project Tags is the Claude API operation, part of the beta organization endpoints, that sets or removes a project's tags. It is called with the POST method, with `claude_project_id` in the path identifying the project:

```
POST /v1/organizations/apps/projects/{claude_project_id}/tags
```

The operation works as a merge. Whatever changes the request contains are combined with the tags the project already has, and any key that the request does not name keeps its existing value.